**Reading date, amount and status from Square settlement data**

To reconcile Square money, Claude needs the day funds reached the bank account and the net sum in cents. These come from `arrived_at` and `amount_money.amount`, while `id` identifies the record, and only records whose `status` is `PAID` take part. Each record spans 1–2 business days of sales. The month-end-prep skill's settlements reference, in Anthropic's Small Business plugin, draws these fields from the Square Payouts API and notes that Square calls its settlements Payouts.